Twenty minutes after an administrator withdrew an agent's permission, an open conversation in a construction-estimating app is still fetching supplier prices. The developer suspects a bug.

This matches how tokens work under workload authorization grants (beta) in self-hosted Claude Managed Agents, where the server trades a signed agent JWT for an OAuth access token. An issued token can work until it expires, even when it has been revoked. The self-hosted servers also reuse a session's token until it nears expiry, for an hour at most. During that time, the session can miss changes made at the authorization server.

Revocation alone is therefore only one part of stopping access. Removing the MCP server's entries and toolsets from the agent and its subagents makes new calls under the grant fail, and restarting the servers is part of the procedure too.